Going deeper into one piece of a Claude explanation can take a single click. After an interactive orbit diagram, a learner curious about angular momentum presses the matching button, which sends a follow-up prompt, and a new visual on that tighter question appears below without removing the original. Scrolling moves between them. These are the follow-up buttons along the bottom of Claude's inline visuals.